During an architecture review, a platform engineer is asked the worst-case question about the Model Context Protocol (MCP): if everyone at the top of the project left, would decisions simply stop?

They would not, according to SEP-2148, the MCP Contributor Ladder, a Specification Enhancement Proposal created 2026-01-15 that has reached Final status. When no Lead Maintainers remain (the role with ultimate authority over direction and governance), the Core Maintainers take over two tasks with two different thresholds. They must appoint a new Lead Maintainer within 30 days, and that appointment takes a majority vote. In the meantime the project operates by a two-thirds vote of Core Maintainers, and this lasts until the new Lead Maintainer is appointed. The engineer should keep the numbers apart in his notes: majority for choosing the successor, two-thirds for running the project.